# Postmortem exercise: the Compliance API poller that kept falling behind

This fictional postmortem concerns a scheduled job that reads the Activity Feed of the Claude Compliance API using cursors, the opaque position markers that each response returns as `first_id` and `last_id`.

**What was observed.** On busy days, the newest activities reached storage several runs late, although every run reported success.

**The code.**

```text
page = GET /v1/compliance/activities?before_id={stored_cursor}&limit=5000
store(page.data)
persist(page.first_id)
```

**Root cause.** The author assumed that one request returns everything new. A request with `before_id` returns just the page adjacent to the cursor. Whenever `has_more` came back `true`, the remaining pages were the newer ones, running from that response's `first_id` up to the present. The job ignored the flag, so those pages waited, unread, for a later run.

**A fix that was rejected.** One reviewer proposed saving `last_id` and sending it as `after_id`. That pairing travels the opposite way and is the one for a backfill. To fetch activities newer than the saved position, `first_id` goes back unchanged as `before_id`. The direction was already right; the iteration was missing.

**The fix that shipped.**

```text
cursor = stored_cursor
loop:
  page = GET /v1/compliance/activities?before_id={cursor}&limit=5000
  store(page.data)
  if page.first_id is not null:
    cursor = page.first_id
  if not page.has_more: break
persist(cursor)
```

**What changed.**

- The job keeps requesting pages until `has_more` is `false`.
- The cursor advances in memory only when a page supplies a non-null `first_id`.
- The durable write happens a single time, after the loop ends, so the saved value is the `first_id` from the final response and never one from a page that still reported `has_more: true`.